No session can start in Claude Managed Agents until there is an agent for it to reference. Under the `managed-agents-2026-04-01` beta, the session request points at an existing agent by ID, so a developer has to obtain that ID beforehand. It comes from creating the agent with `POST /v1/agents`, which answers with an object such as `{ "id": "agent_abc123", ... }`. Only then is `POST /v1/sessions` sent, with `agent_abc123` placed in its `agent` field, for example as `"agent": "agent_abc123"`.